Upgrade special cases for self-hosted Claude Managed Agents are the extra tasks that particular Kubernetes, Docker Compose, database, sign-in, and network setups require when moving to a new release. Two default rules cover them. The extra work happens while the old release is still running, and settings are edited only in the new release's files. An individual special case can override either rule by saying so.